**Unicode domain entries: tolerated in one API, rejected in the other**

A domain written with Unicode characters is accepted, though discouraged, in domain filtering for the Messages API server tools. The same entry is rejected by Claude Managed Agents, the beta API behind the `managed-agents-2026-04-01` header, where domains have to be ASCII. Converting the name to Punycode, the form that uses `xn--`, makes it suitable for an agent's `allowed_domains` or `blocked_domains` list on `web_search` or `web_fetch`.